A controller at a furniture wholesaler keeps the company's books, stock records and staff time in NetSuite, and she has started using Claude for drafting and analysis. She wonders whether anything ready-made connects the two kinds of work, so that she does not have to describe each business process from scratch.

The Claude marketplace lists a plugin for this called NetSuite SuiteSkills. Its listing describes it as "NetSuite skills for insights and workflows across your business." That wording covers both of her interests: getting insights and carrying out workflows, in more than one department.

To find it, she opens claude.com/marketplace/plugins/netsuite-suiteskills. The page shows the description, an "Add to Claude" button that opens in a new tab, and a "What's included" list naming the skills that come with the plugin.